Odile leads a small consulting team with strict house rules: workbooks follow certain modeling conventions and decks follow a slide template. She keeps both rule sets in a notes file and pastes the matching one whenever a job moves from Excel to PowerPoint.

Skills remove the pasting. A Skill that she has enabled in her Claude settings applies when Claude works in Excel, PowerPoint, Word, or Outlook during a cross-app task, meaning a task where the Claude add-ins for Microsoft 365 read from one app and edit another. With one Skill that enforces the team's modeling conventions and another that matches the slide template, Claude uses the first in Excel and the second in PowerPoint as it moves through the workflow. Odile enables both Skills in Claude settings, turns on "Let Claude work across files" in each add-in, and keeps the files open.